The MCP connector setting in the Claude Console reaches beyond session creation in Claude Managed Agents (beta). Once an organization admin has turned the connector off, two more operations fail. One is updating a session to add a Model Context Protocol (MCP) server. The other is validating an MCP OAuth credential kept in a vault, which is a collection of credentials registered once and referenced by ID. Both keep failing for as long as the connector stays off. Amazon Bedrock has no such Console setting.